Owen manages a small roofing crew and pays suppliers on Fridays. Some of his bills are clean files, some are clear photos, and one has a handwritten amount. He needs to know which numbers he can trust before money moves.

The ap-processor skill in Anthropic's Small Business plugin tags every extracted field with one of three confidence levels:

- **High** covers machine-readable text, or a number that foots, meaning it adds up against the lines.
- **Medium** covers a value read from an image that is internally consistent.
- **Low** covers glare, cropping, handwriting, or a total that does not foot.

Low-confidence money fields are surfaced by vendor and invoice number. They are never used to build a payment run, the batch of bills to be paid, until the owner confirms them. Owen's handwritten amount waits for his confirmation.